Nadia, a site reliability engineer, builds an alert that announces "someone edited Claude's settings" whenever a Slack channel's last-changed time moves forward. A colleague asks whether that message is always true.

It is not always true. The timestamp is the read-only `updated_at` attribute of `anthropic_beta_claude_tag_slack_channel` in the Anthropic Terraform provider (public beta), and it gives the time Claude Tag's record of the channel last changed. It moves on every change to a setting. It can also move when something changes that no response holds, so the visible settings may be identical afterwards. A later value tells Nadia to read the channel again, and comparing the settings tells her whether one changed.

Her alert also has a blind spot. Attaching or detaching a Bundle does not by itself move `updated_at`, so the timestamp cannot be relied on to signal those events.